A news-aggregation company runs its Claude Platform log check in a throwaway container. Each run fetches the newest signed checkpoint, validates the signature, reports success, and discards everything.

This setup cannot detect a rewritten past. With the Access Transparency transparency log (beta), protection against rewritten history comes from the checkpoints a customer keeps. A checkpoint is a signed statement committing to all log entries so far, and two checks use it. A signature from a key listed in Anthropic's published key fingerprints proves the checkpoint came from Anthropic's log. A consistency proof starting from the checkpoint saved last time proves that the history already observed only grew. The container does the first check and has nothing saved for the second. The fix is to write the last verified checkpoint to durable storage and verify consistency from it on each run, at least daily.